**Where a late result goes**

A late result is output for an async tool call on the Claude API, sent after the call's initial running result. Its placement follows from Claude's most recent response. If that response made tool calls, the late result joins the `user` message that answers those calls. If the response ended the turn, the late result may form the entire `user` message, except when that response was empty, with no blocks in its `content`.